A clinical researcher named Tomás has never used an AI assistant and assumes any training on the topic is written for programmers. His free time comes in gaps of a few minutes between patient visits and meetings.

AI Fluency for Scientists (beta), a course on Claude Academy, suits him on both counts. It is meant for working scientists in the life sciences, whether their work is at the bench, computational or clinical, and it needs no prior AI experience. Every lesson runs between 2 and 7 minutes, so one fits into a short break.

Most of the lessons are hands-on exercises done in Claude, which means Tomás will spend much of the course typing prompts and looking at the replies himself. He should plan to have Claude open while he works through it.